The maintainer of a game-server moderation agent wants a trail showing why tool calls were permitted, held or blocked. Her first draft is a strict switch statement that throws on any label it hasn't seen, which would crash the stream loop.

Claude Managed Agents reports the permission evaluation in `event.evaluation` on tool-use events. For audit, log it, including its `type` and `reason_code`. Client code should tolerate a `type` or `reason_code` it doesn't recognize: branch on known values and pass unknown ones through. For calls the server denies under the `auto` policy, `evaluation.evaluated_permission.reason_code` is `'high_risk'` or `'indeterminate'`.

Logging the whole object keeps unfamiliar values intact. In TypeScript, over the SDK's event stream:

```ts
for await (const event of stream) {
  if (event.type === 'agent.tool_use' || event.type === 'agent.mcp_tool_use' || event.type === 'agent.custom_tool_use') {
    console.log(event.id, JSON.stringify(event.evaluation))
  }
}
```

Her switch's default case should record the value rather than throw.